**Retrospective: the retirement date we copied from the wrong calendar**

**Background.** A ticket-summarizing service called Claude Sonnet 4 through Claude Models on Google Cloud (Google managed), the offering that Google runs within Agent Platform. Its configuration held the ID `claude-sonnet-4@20250514`, and that model is marked deprecated.

**What went wrong.** An engineer filled in the planning sheet with a date taken from the Claude API schedule. A reviewer pointed out that this schedule doesn't govern our traffic. Google decides the lifecycle dates for the models that this offering serves, and its dates can differ from the ones for the Claude API. Two sprints had been planned around a date that nobody had verified for our platform.

**Corrections made.**

1. The sheet now links to Google Cloud's "Anthropic Claude models on Agent Platform" page, which gives a model's current retirement date.
2. We wrote down the four Sonnet models that are not marked deprecated, with their Agent Platform IDs: Sonnet 4.6 (`claude-sonnet-4-6`), Sonnet 5 (`claude-sonnet-5`), Sonnet 5.5 (`claude-sonnet-5-5`) and Sonnet 5.6 (`claude-sonnet-5-6`).
3. Before picking one, the owner confirms that it is offered where we call it, because the set of Claude models varies by region. A search for "Claude" in Model Garden answers this, and so does the Google Cloud page from the first item.

**Side note.** A sibling team that prefers Opus handed its code changes to Claude Code instead of editing by hand, by entering this prompt:

```text
/claude-api migrate this project to the latest Claude Opus model
```